To watch frames that a Windows app has dumped from the Zoom Video SDK into a file named `video.yuv`, the format has to be spelled out by hand, because raw YUV files carry no headers. For 1280×720 frames in the I420 planar layout, the partner-built Zoom plugin in anthropics/knowledge-work-plugins uses FFplay with three explicit settings: the dimensions, `yuv420p` as the pixel format, and `rawvideo` as the input type. The full command is `ffplay -video_size 1280x720 -pixel_format yuv420p -f rawvideo video.yuv`.